**Q: Just confirming: the Recording Download Pipeline in the Zoom Claude plugin is the same thing as Zoom's Bring Your Own Storage feature, right?**

No, they are different, and the Zoom plugin in anthropics/knowledge-work-plugins says so explicitly. The Recording Download Pipeline takes Zoom Meeting cloud recordings and downloads them to your own storage using webhooks and the REST API. Video SDK BYOS (Bring Your Own Storage) works another way: it saves recordings directly to S3, without downloading them through Zoom servers. If you want true BYOS, the plugin directs you to its `zoom-video-sdk` skill instead of the Recording Download Pipeline use case.